**plan-payroll: the default visual artifact**

By default, the plan-payroll skill in Anthropic's Small Business plugin produces its closing recap as a visual artifact, meaning an HTML page in the plugin's house style. The cash verdict is the lead stat tile. Reminders sent and their projected collections are set in tabular-nums, and the totals of the staged payroll run carry a pill on any flag still open. Cash that is only projected is labeled as projected. When the owner's output preference is "best for skill," the same artifact is used, since the recap is one screen answering "can I make payroll."